**Q: I understand `match` in an Anthropic federation rule. What other fields does a rule for an Azure workload carry?**

Beyond `name` and `match`, the example rule for an Azure managed identity calling the Claude API sets five more:

```json
"issuer_id": "fdis_...",
"target": {
  "type": "service_account",
  "service_account_id": "svac_..."
},
"workspace_id": "wrkspc_...",
"oauth_scope": "workspace:developer",
"token_lifetime_seconds": 600
```

`issuer_id` points at the federation issuer for your Microsoft Entra tenant, `target` names the service account, and `workspace_id` names the workspace. The OAuth scope is `workspace:developer`. The `600` in `token_lifetime_seconds` is the lifetime of the Anthropic access token returned by the exchange, which the SDK refreshes. It is not the Entra token's lifetime.